How can a service that works for one customer be kept out of other customers' workspaces on Claude Platform on AWS? With one workspace per customer, each principal in AWS identity and access management (IAM) can be confined to one of them. The tool is an IAM policy that names the workspace's Amazon Resource Name (ARN). Don't count on it fully in the Claude Console, where certain pages skip IAM checks and a session is organization-wide.